The assistant for a theater's lighting desk has a custom tool named `wait` that inserts a delay between cues. Now the developer is moving a slow cue-sheet export into the background and hopes that this tool can also cover pausing for the export.

It can't. Async tools on the Claude API rely on the platform's own wait tool, which gives Claude a way to wait for a result. Its type is `wait_20261101` and its name is `wait`:

```json
{ "type": "wait_20261101", "name": "wait", "max_wait_seconds": 600 }
```

A custom tool that happens to be called `wait` isn't accepted as the wait tool, and the `tools` list can't hold the two together. The fix is to rename the lighting tool, for example to `cue_delay`, and add the entry above from the conversation's first request. The model must be one that supports async tools.